**My asyncio code runs Claude's tool calls with `gather`, and the browser agent sometimes types before the search box has focus. What's going on?**

Concurrency is the bug. With the Claude API's browser use tool (`browser_toolset_20260801`), an assistant turn holding several member `tool_use` blocks is called a batch action. It looks exactly like parallel tool use in the response, but your executor (the code that drives the browser) has to run the blocks sequentially, in the order they appear. A typical batch has these three calls:

```text
left_click  {"target": {"type": "ref", "ref": "ref_3"}}
type        {"text": "install"}
key         {"text": "Enter"}
```

Later calls usually depend on earlier ones, as the typing here depends on the click. Replace `gather` with a plain loop over the `tool_use` blocks in `response.content`.